**Update Workspace: HTTP 400 codes for external keys and user profiles**

Update Workspace is a beta Claude API endpoint (`POST /v1/organizations/workspaces/{workspace_id}`) whose body accepts `external_key_id`, the ID of a customer-managed encryption key configuration, and `user_profile_id`, the ID of a user profile to attach. Its HTTP 400 error codes that name keys or user profiles include `external_key_validation_failed`, `external_key_validation_timed_out`, `key_profile_mismatch`, `user_profile_cleared` and `user_profile_not_found`. The code is the value of `error.details.error_code`.